**Q: I'm on the Free plan and assumed connected apps like Gmail were off limits when I use Claude's voice feature. Is that right?**

That assumption is wrong. Connected tools behave the same in Claude voice mode (the beta feature for spoken conversations) as they do in text chat, and they follow whatever rules your plan sets. On the Free plan you can connect one tool, so you could connect Gmail and ask about your email out loud. Paid plans can connect more than one, for example Gmail, Google Calendar, Google Docs, and Slack.

Keep in mind that voice mode can't show every result on screen, and calling on several tools at once can cause a short delay.